**Four copy patterns compared in the Design plugin's ux-copy skill**

The ux-copy skill in Anthropic's Design plugin treats interface elements differently. Error messages and empty states each follow a three-part structure, while calls to action (CTAs) and confirmation dialogs follow short sets of rules.

| Element | Pattern | Example from the skill |
|---|---|---|
| Error message | What happened + why + how to fix | "Payment declined. Your card was declined by your bank. Try a different card or contact your bank." |
| Empty state | What this is + why it's empty + how to start | "No projects yet. Create your first project to start collaborating with your team." |
| CTA | Start with a verb, be specific, match the outcome to the label | "Start free trial", "Save changes", "Download report" |
| Confirmation dialog | Make the action clear, describe consequences, label buttons with the action | "Delete 3 files?", "This can't be undone", "Delete files" / "Keep files" |

The two three-part structures share a shape. Each puts a reason in the middle and ends with a next step. They differ at the opening, where an error reports what happened and an empty state explains what the user is looking at. They differ again at the close, where the error offers a fix and the empty state offers a way to begin.

CTAs and confirmation dialogs are alike in rejecting generic wording. For a CTA, the skill prefers "Create account" to "Submit". For a confirmation dialog, it prefers the question "Delete 3 files?" to "Are you sure?", and it replaces the buttons "OK" / "Cancel" with "Delete files" / "Keep files". The instruction to describe consequences appears only in the dialog pattern.